Ingrid is an Owner of her company's Claude organization. A developer messages her: his pull request shows nothing about who still has to approve, it isn't a draft, and the policy file is in the right place.

The absent check is Claude Approvals, and an Owner or Claude Ship admin has three things to check for the Claude organization:

1. Whether the organization qualifies for Claude Approvals under its availability terms.
2. Whether the Claude GitHub App can access the repository and is linked. Ingrid finds this on **Organization settings > Git providers**, at https://claude.ai/admin-settings/source-control.
3. Whether Approvals is turned off here. The **Approvals** column and the **Approve** row on **Organization settings > Claude Ship**, at https://claude.ai/admin-settings/claude-ship, show this.

An Owner and a Claude Ship admin are both suitable people to ask, so the developer could have gone to either.